**Building and testing a Paddle integration with an agent**

A developer who needs integration code written, webhooks configured, or events simulated for testing can hand those tasks to an agent, as the Claude marketplace listing for the Paddle plugin describes it. Testing is the stated purpose of the event simulation. All three tasks become available once the agent has connected to a hosted Model Context Protocol server, the Paddle MCP server.